**Q: For a polynomial recurrence, can't a math-olympiad solver simply compute b_30 and look at the result?**

A: Not when the polynomial has degree 2 or more. The solver heuristics file in Anthropic's math-olympiad plugin flags this as a trap: for a recurrence like b_{n+1} = P(b_n), where P is a polynomial of degree ≥ 2, the terms b_n grow doubly-exponentially, so b_30 cannot be computed exactly. The file tells solvers to work in ℤ/2^m (or ℤ/p^m) from the start, which means tracking only residues modulo that power. The congruence b_n ≡ r_n (mod 2^m) should then be proved by induction on n rather than by computing b_n.